Grant a secret no more access than Claude requires before you store it for use from Slack. The reason lies in how a Claude Tag Bundle is shared: wherever it is attached, every person who can work with Claude there can ask Claude to use its credentials. A billing API key in a Bundle attached to a support channel is one example. Keep this in mind when adding credentials with the beta Claude Tag API, which only Claude Enterprise organizations can use.